**Hi! Beginner here. My Claude app builds a little landing page for each test prompt, and I'm iterating with `/claude-api hillclimb`. How do I get the page itself next to the conversation?**

Your eval runner does two things. It writes the HTML to disk under the variant directory, the folder for that round's version such as `v2/`. Then it lists the file on the assistant turn that produced it, inside the trace file that records the conversation:

```json
{"role":"assistant","content":"...","attachments":[{"kind":"html","ref":"v2/out/case_3.html"}]}
```

The `ref` is relative to the flow root. The full viewer renders the page below that turn, while the lite report only links the trace, leaving you to open the file.